A developer who wants synchronous transcription from Zoom Scribe through their own Node.js backend can start from a minimal proxy that uses `express` for the server, `multer` for file uploads and `jsrsasign` for signing tokens. That proxy is the Fast Mode Node Example, found at `partner-built/zoom-plugin/skills/scribe/examples/fast-mode-node.md` in the GitHub repository anthropics/knowledge-work-plugins, where it belongs to the Zoom plugin's scribe skill. Its setup lines are these:

```js
const app = express();
const upload = multer({ storage: multer.memoryStorage() });
app.use(express.json());
```